An online bookstore's engineering director is writing a handover before a long leave. Someone must be able to do everything she does on the organization's security review page in claude.ai, including switching it back on if it gets disabled.

Full control of the Security posture page comes from three sources: the **Owner** role, the **Primary owner** role, or a custom role with **Owner access**, which is a row on the custom role's **Admin permissions** tab. A member with any of these can see the page, attest on it, clear an attestation, and turn the page off and on.

The last ability decides the handover, because the **Can manage** setting in the **Security posture** row covers the other three but not that one. If the director's deputy gets access through a custom role with **Owner access**, the deputy's role type on the Members page must be **Custom**.